**A chat that starts light and turns serious**

Conversations in a home-renovation advisor usually open with small talk about paint colors and later reach a detailed materials estimate. The developer wants Claude to be economical early on and thorough for the estimate, without losing the prompt cache built up over the conversation.

Effort is the Claude Platform setting that governs this. It controls how many tokens Claude spends on a response, trading thoroughness for token efficiency. To change the level partway through, there is per-message effort: a per-message `output_config` changes the effort level for later turns of the conversation, and doing it this way keeps the prompt cache. The advisor can begin at a token-efficient level and, when the user asks for the estimate, supply a per-message `output_config` so that the turns from then on are handled more thoroughly.